**Q: I added `cache_control` to my two small tools on Claude Sonnet 5. No errors, but no savings either. What's going on, and what should caching cost?**

Check the length of the prefix, which is the part of the request up to your cache point. On Claude Sonnet 5, a cached prefix has to be at least 1,024 tokens. When it's shorter, nothing is cached and no error says so.

When prompt caching does take effect on Sonnet 5, reading the cached prefix costs a tenth of the normal input price, and writing it costs 1.25 times the normal input price. Those figures are for Sonnet 5, and the price of a cache read differs by model.